**What the "Without programmatic access" path deploys**

"Without programmatic access" is the manual Docker Compose install path for MCP tunnels on Claude Platform, a feature in research preview. It is meant for a tunnel on which **Set up programmatic access** was left off, and for local development and testing. Its `docker-compose.yaml` declares two services: `mcp-proxy`, which routes requests to your MCP servers, and `cloudflared`, which forwards incoming requests to that proxy. No `setup` service is defined. A third service, `hello-mcp`, appears only when you append the optional sample MCP server.